High request volume combined with outputs that can be verified describes the kind of Claude API workload suited to the bottom of the model lineup. Long agentic loops are a poor match for it. The evidence comes from knowledge questions: compared with the model one tier below Claude Fable 5.1, the cheap option spent only a fraction per question, but its accuracy was markedly worse. That option is the smallest Claude model.